# Worked example: reviewing a pull request against the C# SDK's REVIEW.md

Suppose a hypothetical pull request to anthropics/anthropic-sdk-csharp, the official Anthropic SDK for C#, adds a hand-written helper to a library project under `src/`. A reviewer applying the repository's `REVIEW.md` would reach these findings, each marked Important.

**Naming.** The helper has a new public option spelled `APIKey`, which overrides nothing, implements nothing and is not the same option on another client. Initialisms are written like words, so the spelling should be `ApiKey`. A two-letter initialism, as in `IPAddress`, would have passed, and so would `GitLab`, since a product name that isn't an initialism keeps its capitals. A new name using `ID` should use `Id` or `Ids`, whatever generated code has.

**Await.** The helper contains the first line below, and the rule calls for the second.

```csharp
var message = await client.Messages.Create(parameters);
var message = await client.Messages.Create(parameters).ConfigureAwait(false);
```

The first form would be left alone in `src/Anthropic.Tests` or `examples/`, and `await foreach` is also outside the rule.

**Request handling.** The helper fills in a default on a request the caller built. Defaulting, validating, reordering or dropping part of such a request is reported, as is a client-side copy of validation that the API does.

**Behavior.** The default applies even with the PR's feature switched off, and no test fails before the change and passes after. Each is a finding. The PR also fixes one of two copies of the same logic, which is a third.

**Comments.** A five-line comment sits on a private method, past the three-line limit for symbols that are not public. Another comment only restates the code, and it is reported too.